Poking around a test session, a developer of a fleet-telemetry agent asks it to list what its shell can see. The output includes the cloud credentials file that the job-polling process uses, and a request to the cloud metadata server succeeds. The agent runs on Claude Managed Agents (beta) through Claude Platform on AWS, with self-hosted sandboxes.

Both findings need fixing. On a cloud platform, the worker (the process that claims work and serves sessions) authenticates with that platform's credentials rather than the environment service key. Tools run with whatever permissions the process in the sandbox has, so anything visible to that process is visible to the agent's commands.

The rule holds on every cloud platform, including Claude Models on Google Cloud (Anthropic managed): run tool calls somewhere with no access to the worker's cloud credentials and no route to the metadata server. The developer moves tool execution to such a place.